**Q: What does a single-agent-loop check-in look like?**

In Anthropic's single-agent-loop skill (anthropics/single-agent-loop-kit), a check-in opens with a `## Check-in:` heading naming the stop, followed by **Found**, **Recommend** and **Need from you** sections. It ends on one question with spelled-out answers, answerable in a word or two, for example "Fold returns next? yes / merge orders and shipping first".

The length is about fifteen lines with at most one small table, or about twenty-five lines after a change. Detail lives in `single-loop/PLAN.md`, where questions only an owner can answer go under "Open questions for owners". The questions that step 1, the baseline, asks when it has to build an eval are also stops, but they skip this layout because they ask for material, not a decision.